**PKCE value generation in the Zoom plugin's Express backend**

The Express backend in the In-Client OAuth example of the partner-built Zoom plugin (Anthropic's `knowledge-work-plugins` repository) builds three values with the `crypto` module. The verifier, PKCE's secret, is 32 random bytes encoded as hex. The challenge is the SHA-256 hash of that verifier, encoded as `base64url`. The state, checked later at the token endpoint, is 16 random bytes in hex.

```javascript
const verifier = crypto.randomBytes(32).toString('hex');
const challenge = crypto.createHash('sha256')
  .update(verifier)
  .digest('base64url');
const state = crypto.randomBytes(16).toString('hex');
```